Marisol leads a two-person team building an iPhone app for a language school. Her teammate has finished the code that decides whether a user joins a class or starts one, and asks what to build next and which meeting features to listen for.

In the Meeting SDK iOS lifecycle workflow of the Zoom plugin (partner-built, in the anthropics/knowledge-work-plugins repository), the join/start decision branch is step three, and in-meeting event wiring follows it as step four. Event wiring covers audio, video, chat, share and webinar events, with the qualifier "where needed."

That qualifier shapes Marisol's answer. Her teammate wires the events the app actually uses. If the school's classes rely on audio, video and chat but never run webinars, the webinar events are not needed.